**Moving to Google Cloud: will our structured outputs load behave the same?**

*We send a single JSON output schema at high speed and are switching to Claude Models on Google Cloud (Google managed). Anything to adjust?*

Lower your send rate. A JSON output schema is compiled before Claude runs, and some requests are more likely to hit compilation errors (429 `rate_limit_error` or 529 `overloaded_error`) even with just one schema:

* Requests on Claude Models on Google Cloud (Google managed) or Amazon Bedrock
* Requests from an organization with HIPAA readiness enabled
* Requests in a workspace with a customer-managed encryption key

All three kinds should be sent more slowly. On those two platforms, using up your organization's share of compile time returns a 529 rather than a 429. Some limits differ on Claude 5.5 and earlier models.